**Q: My test suite makes a user profile in setup and removes it in teardown. Will that pattern hold up on Claude Models on Google Cloud (Anthropic managed)?**

Setup will, but don't build the teardown on deletion. On this Anthropic-operated platform, four user profile operations are supported: create, retrieve, list and update. The docs don't list delete here, so a test suite or application shouldn't assume that it can remove a profile. One option is to create a test profile once, then retrieve and update it across runs.

The four supported operations also have a condition: use the latest SDK client, or call the organization-level base URL. Older clients fail, for example Python before 2.3.0, which sends these calls to the workspace URL.